**Claude on iPhone: can't find the model switcher. Where is it?**

It's the model name in the message box. If the name isn't showing, tap the message box first, then tap the model name. From the list that opens, tap the model you want, or tap "More models" for others.

The same list on iPhone also holds the effort setting, which controls how much thinking Claude applies to a response. Tap "Effort" there and choose a level. Keep in mind that some Claude models don't have effort levels, so this setting isn't something you can adjust for every model in the list.